An accepted risk in Security posture results is tied to the wording of the control's current value. If Anthropic rewords that current value, an accepted risk on it is not in effect. In responses from the Compliance API endpoint `GET /v1/compliance/organizations/{organization_id}/security_posture`, each control entry has a `current_value` field, with text such as `"On"` or `"Off"`, and controls with an accepted risk in effect are among those rated `passed`.